**Checking a server every 3000 ms as a backup for Zoom command messages**

Every three seconds, a browser client can ask a server whether the data it expects is ready, and stop asking when it is. The loop below requests a sample status URL keyed by `sessionName` and parses the reply as JSON. A truthy `data.ready` cancels the timer and hands the object to `handleData`.

```javascript
const pollTimer = setInterval(async () => {
    const res = await fetch(`/api/status/${sessionName}`);
    const data = await res.json();
    if (data.ready) {
        clearInterval(pollTimer);
        handleData(data);
    }
}, 3000);
```

This is the server-side polling fallback that the Zoom plugin's Video SDK Web command channel guide, in Anthropic's knowledge-work-plugins repository, offers for cross-SDK messages that do not arrive.